**Q: I'm new to this. I'm entering my webhook URL for Zoom RTMS events, and Zoom sends my endpoint some kind of check. What am I supposed to send back?**

That check is Zoom's URL validation challenge, which arrives as the event `endpoint.url_validation` when you configure the webhook URL. Your handler takes `payload.plainToken`, computes its HMAC-SHA256 hex digest using your secret token as the key, and replies with JSON holding both the original token and the digest. The Zoom plugin in Anthropic's knowledge-work-plugins repository shows this example, which reads the key from `process.env.ZOOM_SECRET_TOKEN`:

```javascript
const { event, payload } = req.body;

if (event === 'endpoint.url_validation') {
  const hash = crypto
    .createHmac('sha256', process.env.ZOOM_SECRET_TOKEN)
    .update(payload.plainToken)
    .digest('hex');

  return res.json({
    plainToken: payload.plainToken,
    encryptedToken: hash
  });
}
```